`prompts/again.md` is a prompt file in the pr-review-crew quickstart, part of the GitHub repository anthropics/claude-quickstarts. In that quickstart, a crew of Claude agents reviews each pull request that is ready for review. The file asks the reviewing agent for one more pass over its work before it stops. Its opening sentence reads: "Go back over your review once more before you finish."